Orchestrator designs on the Claude API give planning to a frontier Claude model and bulk work to cheaper worker models. The design buys something only when real bulk exists to hand off: many independent pieces, ideally too many for one context window. A job that is one dependent chain, or that fits in a single context, still incurs a plan, a handoff and a merge, which a lone model gets for free. In every such case that Anthropic measured, the coordinator's own model, running alone at a lower effort setting, came out ahead.